`delta`, `usage` and `context_management` are sibling fields in the final `message_delta` event of a streamed Messages API response that uses context editing, the Claude API beta (`context-management-2025-06-27`) for server-side clearing of old content. `delta` holds `stop_reason` and `stop_sequence`, `usage` holds token usage, and `context_management.applied_edits` lists the edits made to the request. The array's entries are omitted below.

```json
{
  "type": "message_delta",
  "delta": {
    "stop_reason": "end_turn",
    "stop_sequence": null
  },
  "usage": {
    "output_tokens": 1024
  },
  "context_management": {
    "applied_edits": [
      // ...
    ]
  }
}
```